**Q: Does the SDK need me to set a session token header myself when my job runs under an IAM role?**

No. The SDK clients for Claude Platform on AWS look at where the credentials came from and handle the `x-amz-security-token` header automatically.

The decision falls to you only in cURL requests, and it depends on the type of AWS credential:

- **Temporary credentials**, such as IAM roles, SSO or STS: the `x-amz-security-token` header is required.
- **Long-term IAM user credentials:** omit the header.

So your role-based job needs nothing extra while it uses the SDK. If you later reproduce one of its calls in cURL with the same role credentials, add the header to that command.